A contract-review product was tuned and signed off on Claude Fable 5.1 last quarter. With a newer release out, the developer worries that the tested model has disappeared, and she also has a fresh feature to build.

Claude Fable 5.1 is the previous Fable, still served on the Claude API and selectable by its ID, `claude-fable-5-1`. The existing pipeline can keep calling it. Per million tokens (MTok), it costs $10 for input and $50 for output, cache reads are $0.25 (0.025x the input price), and batch is $5 / $25. It has a 1M context by default and a 128K max output, which are the figures to use when sizing long contracts.

For the new feature, she should prefer `claude-fable-5-2`. Claude Fable 5.2 is the current Fable and is priced lower, at $8 / $40 per MTok.